**A queryable graph of assets and their relationships**

Cloud resources, identities, devices and vulnerabilities can be mapped into one graph that also records how they relate to each other and that can be queried. Building such a graph is what JupiterOne does, by the account of its listing in the Claude marketplace. The listing's term for the product is an agentic risk management platform.